Before a data-handling plan depends on files expiring, one check comes first: the File expiration section of `https://platform.claude.com/docs/en/build-with-claude/files.md`. The reason is that expiry in the Claude Files API should not be treated as a guaranteed-deletion control. The caution covers every permitted lifetime, from 3,600 seconds to 7,776,000 seconds, that C# code passes to `client.Files.Upload` through `FileUploadParams.ExpiresInSeconds` in the Anthropic SDK (12.41.0 or later).